Model access is the Claude Enterprise setting that determines which models are available at all. It can be applied to the entire organization or to a custom role. It belongs to the model settings, the controls that shape how many tokens a task uses, as opposed to spend limits, which set how much can be spent. Model choice directly affects spend for organizations on usage-based billing.